**Asking about a private channel from somewhere else**

Someone who asks Claude about a private channel from a different channel or from a DM (direct message) gets a Claude that acts as though the channel, its tools and its memory are not there. Having Claude read or act in a private channel is reserved for that channel's members. This behavior comes from a rule in Claude Tag: a private channel's boundary is also Claude's boundary.